**Q: Inbound from Anthropic's IPs is a no on our network. Options for reaching our MCP server from Claude?**

Use an MCP tunnel. Being unable to allow inbound traffic from Anthropic's IP addresses is one of the two situations that call for one. The other is a Model Context Protocol (MCP) server that can't have a public endpoint. A tunnel gives Claude a path to your server through connections that start inside your network, so you add no inbound firewall rules.

For apps and agents built with the Messages API or Managed Agents on Claude Platform, tunnels are in research preview and you request access. For members working in claude.ai on Claude Enterprise, ask your Anthropic account team.